**How far back does the cache break?**

A developer estimating cache losses might assume that only the last assistant reply is affected by a new question. On Claude Haiku 4.5, the miss reaches back to the oldest reasoning block that gets removed, because a user message that isn't a tool result takes out all earlier thinking blocks. The most recent block does not mark the boundary. This is the prompt caching effect of stripping earlier thinking, a default that Claude Sonnet 4.5, Claude Opus 4.1, Claude Opus 4 and Claude Sonnet 4 also have on platforms that still serve them.